The Zite plugin, according to its listing in the Claude marketplace, helps users do four things with their private workspace data through Claude: inspect it, query it, analyze it and update it. The listing names what this covers as databases, tables, fields, records and aggregations. Both reading and changing data are therefore part of the plugin's stated scope.